**Why a repository's settings can't switch on Remote Control automatically**

A repository's `.claude/settings.json` or `.claude/settings.local.json` can disable the automatic start of Remote Control in Claude Code, but neither file can enable it. Enabling happens at user scope, using the `/config` command. This one-way rule for Remote Control auto-start arrived with Claude Code 2.1.222 on August 4, 2026.